**Q: Our team uses Claude Code through different cloud providers. Which of them get web search? The Bedrock people say they don't have it.**

Your Bedrock colleagues are right: Claude Code's WebSearch tool isn't available on Amazon Bedrock. It is available on these platforms:

- The Claude API
- Claude Platform on AWS
- Claude Models on Google Cloud (Anthropic managed)
- Microsoft Foundry
- Google Cloud's Agent Platform, where it works with Opus 4, Sonnet 4, Haiku 4.5, and later models

Two pairs of names are easy to confuse. Claude Platform on AWS supports WebSearch even though Amazon Bedrock doesn't. Of the two Google Cloud offerings, the model condition is stated for Agent Platform.